**Scopes affected by `forceRemoveDeletedPlugins`**

`forceRemoveDeletedPlugins`, set to `true` in a Claude Code marketplace's `marketplace.json`, uninstalls newly removed plugins by scope at session start. User-scope installs are uninstalled. Project-scope and local-scope installs are uninstalled only for the folder that the session started in. Plugins installed only through managed settings stay in place. Claude Code lists each plugin it uninstalled under **Needs attention** on the **Installed** tab in `/plugin`. On v2.1.348 or later, users whose `github` or `git` marketplace source has a `path` other than `.claude-plugin/marketplace.json` keep removed plugins.